A board-game designer's playtesting tool asks Claude to simulate thousands of dice rolls, and its developer has been covering the wait with a fake progress bar. Real progress is available on the Claude API. The code execution tool, which lets Claude run Bash commands and edit files in Anthropic's sandboxed container, reports its activity live once streaming is turned on in the Messages API request:

```json
{
  "model": "claude-opus-5-6",
  "max_tokens": 4096,
  "stream": true,
  "messages": [{"role": "user", "content": "Simulate 10,000 rolls of three dice and chart the totals"}],
  "tools": [{"type": "code_execution_20250825", "name": "code_execution"}]
}
```

With `"stream": true`, code execution events are delivered as they occur: the tool call opens, its input streams in, and the result follows. The stream pauses while a command is actually running, so the interface should read that gap as the simulation in progress and show a "running" label until the result block comes.